**`right_click` (browser toolset, beta Messages API)**

`right_click` is a tool in the browser toolset of the Claude Platform's beta Messages API, and its input type is `BetaBrowserRightClickInput`. It performs a right-click in one of two places: at a viewport coordinate, or on an element identified by reference. An element reference is a string such as `ref_7` that a prior `read_page` or `find` result returned.